Before his purchasing colleagues start using a new connection in Claude for saving on software contracts, an IT administrator wants a complete inventory of what it adds, so he can write a short internal guide.

The Tropic listing in the Claude marketplace offers 14 tools:

```
get_supplier_intelligence
get_negotiation_playbook
run_price_benchmark
list_supplier_products
get_server_status
query_contract_documents
create_manual_benchmark_request
list_price_benchmarks
get_price_benchmark
list_contracts
list_expert_insights
list_market_insights
list_redundant_spend
get_redundant_spend
```

Going by their names, six begin with `list`, five with `get`, and one each with `run`, `query` and `create`. The names cover suppliers, negotiation, price benchmarks, contracts, insights, redundant spend and server status. The listing states Tropic's purpose as "Save money on Software + AI contracts", and the administrator's colleagues would connect Tropic through its "Add to Claude" option.